A spreadsheet auditing tool works through a 60-tab financial model, and a broken formula turns up on tab 8. The developer wants Claude to hear about it now, well before the audit ends.

Async tools on the Claude Messages API cover this with a progress update. The audit call was first answered with a running result, a `tool_result` whose `status` is `"running"`. Any further `tool_result` for that call is a late result, and a late result can itself be a running result. It reuses the call's `tool_use_id` and puts the new output in `content`:

```json
{
  "type": "tool_result",
  "tool_use_id": "toolu_01",
  "content": "Job 5: 8 of 60 tabs done so far. Broken formula on tab 8",
  "status": "running"
}
```

Claude sees the finding while the audit continues. Two results for one call need a response from Claude between them.